An inventory accounting lead has a scattered list of checks her warehouse and finance staff perform. Before testing any of them, she wants one table showing which matter, how often each runs and how risky each is.

The sox-testing skill, found in the Finance & Accounting plugin of Anthropic's anthropics/knowledge-work-plugins repository, starts there. It tells Claude to identify the key controls for the chosen control area, such as `inventory`, and present them in a control matrix with these columns:

```
| Control # | Control Description | Type | Frequency | Key/Non-Key | Risk | Assertion |
```

Type is manual, automated or IT-dependent. Frequency is daily, weekly, monthly, quarterly or annual. Risk is high, medium or low. The assertion column draws on the skill's CEAVOP list: completeness, existence/occurrence, accuracy, valuation, obligations/rights and presentation/disclosure. Frequency and risk then drive the sample size in the next step.